Handling complex tasks with minimal steering was the capability Anthropic said it was strengthening with a set of agent updates announced on May 19, 2026. Developers gained access to outcomes (an agent working toward a written rubric), multiagent orchestration (a lead agent delegating to specialists), and webhooks. A fourth feature, dreaming, which extends memory by reviewing past sessions, arrived as a research preview. All four belong to Claude Managed Agents.